Client-side pruning collapses bulky tool results into one-line extracts when a work phase of a Claude API agent loop completes. Doing so rewrites earlier turns. On Claude models that run the preserved-thinking check, which compares the conversation as sent, the rewrite invalidates every later thinking block, and Anthropic lists this as having no workaround. On those models, size tool results and images before the first request that carries them, and clear content later through server-side context editing or compaction.